Commuters ask a transit assistant about delays, and the answers live on a train operator's site and a bus operator's site. The agent does nothing but search and read pages, and its developer believed web lookups demanded full internet access.

In Claude Managed Agents (beta), an agent that uses only the `web_search` and `web_fetch` tools can avoid `unrestricted` networking when its sites can be listed. Under `limited` networking, the environment's `allowed_hosts` list also applies to those two tools, so both operators go there:

```json
{
  "type": "limited",
  "allowed_hosts": ["trains.example.com", "buses.example.com"]
}
```

The field is `allowedHosts` in the Java and PHP SDKs and `AllowedHosts` in C# and Go. Entries are bare hostnames or wildcard patterns, without scheme, port or path. One side effect matters: each host added for the web tools is open to code running in the sandbox as well.